Neither storage nor delivery to Claude happens for an attached file that an organization's data security tools have denied. The rules behind that outcome are written by the organization, inside the security tools it already uses. In Claude Enterprise, this process is the file check feature of inference hooks, the mechanism that connects those tools to Claude.